A funeral-flowers delivery service has a PHP site that already sends single requests to Claude. The owner now wants an Anthropic-hosted agent to plan delivery rounds, and the developer worries that guidance for the newer surface exists only for Python, which would mean a second codebase.

No language switch is needed to get that guidance. The `claude-api` skill, an open-source Agent Skill with reference material for building on Claude, covers the same eight languages on the Messages API and on Claude Managed Agents (beta): Python, TypeScript, C#, Go, Java, PHP, Ruby, and cURL.

In Claude Code, which bundles the skill, the developer asks for help building the agent with Managed Agents, or types `/claude-api`. The skill detects the language from project files and loads the PHP documentation. If a project mixes languages, Claude asks which one applies.